The `POST /v1/agents` body for a code reviewer in Claude Managed Agents (beta `managed-agents-2026-04-01`, cURL) carries four fields: `name`, `model`, `system` and `tools`. They define an agent called "Code Reviewer" on `claude-opus-5-6`. The `POST /v1/sessions` body, sent second because a session needs an agent that already exists, carries `agent`, `environment_id`, `async_tools`, `title` and `resources`. A session can override `model`, `system` and `tools` for itself alone through the `agent_with_overrides` form of `agent`.